**What the Claude Admin API covers, and who can do what**

The Admin API is the part of Claude Platform that manages an organization through code. Work that an administrator would otherwise do by hand in the Claude Console, such as changing a member's role or reviewing API keys, becomes a scriptable call. Claude Console organizations and Claude Enterprise organizations can both use it. Teams commonly apply it to automate onboarding and offboarding, to manage workspace access, and to audit API keys.

Five groups of resources fall within its reach:

- organization members and their roles
- organization invites
- workspaces and the members of each workspace
- API keys
- service accounts, federation issuers, and federation rules

The last group carries a condition: it can be managed only with an access token that has the `org:admin` scope.

Managing members means knowing the roles that they can hold. A Claude Console organization has five organization-level roles, and every one of them includes playground use.

| Role | What it adds to playground use |
| --- | --- |
| `user` | Nothing further |
| `claude_code_user` | Claude Code |
| `developer` | Managing API keys |
| `billing` | Managing billing details |
| `admin` | Everything above, plus managing users |

These names don't carry over to Claude Enterprise organizations, which have a different set of roles that includes owners and a primary owner.

In the SDK, the endpoints are grouped under `client.organization`. The spelling follows each language's conventions: `client.Organization` in C# and Go, `client.organization()` in Java and Rust, and `$client->organization` in PHP. The `ant` command-line tool offers them under `ant organization`.